**Same tool requested twice in one Claude API response, different inputs. How do the outputs get paired with the right request?**

Pairing is done by ID. Every `tool_use` block, which is Claude's request to run a tool, carries a unique `id`. When you return the output, copy that value into the `tool_use_id` field of the matching `tool_result` block. Two requests for `create_calendar_event` share a name but have different IDs, so each result points at exactly one call. With the Python SDK, where `block` is a `tool_use` block from `response.content` and `result` is your tool's output:

```python
{
    "type": "tool_result",
    "tool_use_id": block.id,
    "content": json.dumps(result),
}
```

Note the field names: it is `id` on the request and `tool_use_id` on the result. Error results marked `is_error` need the same matching value.